The moment a customer's relationship with a platform began can be stored on that customer's Claude API user profile. It means the end-user's sign-up time on an `application` profile (an individual using the platform's product) and the time the company became a customer on a `passthrough` profile (a company the platform resells Claude access to). Send a complete RFC 3339 timestamp that is at most 1 minute ahead of the present, using the `onboarded_at` field of `external_user_details`.